An in-house lawyer at a software company reviews contracts from both directions. In the morning he is the seller negotiating with a customer, and by afternoon he is the buyer reading a supplier's terms. His acceptable positions differ depending on which seat he occupies, and renewal dates are easy to lose.

The Commercial Legal plugin for Claude, listed in Anthropic's guide for the legal industry, is built for this work. It reviews vendor agreements, NDAs, and SaaS subscriptions against the playbook the user taught it, meaning the company's own negotiating positions. It keeps separate positions for sales-side and purchasing-side work, so the two roles are reviewed by different standards. The plugin also tracks renewals, routes escalations, and translates findings for business stakeholders. He can run it in Claude Cowork or the Microsoft 365 add-ins, reviewing and approving outputs before anything moves downstream.